**Skills and tools compared in the single-agent-loop-kit contribution template**

The single-agent-loop-kit (anthropics/single-agent-loop-kit) moves a multi-agent system toward one agent loop that loads skills and tools on demand. Its `CONTRIBUTING-skills.md` template has separate shipping checklists for the two, and several of their rules can be set side by side.

| | Skill | Tool |
| --- | --- | --- |
| Owner | The domain team, with one named person responsible for the skill and its eval | The team that owns the API behind the tool |
| What the description says | What the skill covers and when to load it, in one or two sentences | When to use the tool |
| Overlap | None with any existing skill; authors read the others first | None with another tool's description |

Both checklists forbid overlapping descriptions, and both require the description to say when the item applies. The skill checklist also sets a length of one or two sentences and asks the description to state what the skill covers.

The tool checklist adds design rules of its own. A tool should do "one thing a user wants, not one thing an API offers," so it is scoped to a user's goal even though the API's team owns it. It returns raw data. Its preconditions are checked inside the tool itself, and when a check fails, the failure message tells the agent what to do next. A tool that changes something must be marked, so that it goes through approval.

New skills and new tools both go to the same reviewer, the central agent team.